# Memory, search and fetch changes in Claude Code 2.1.336

Claude Code 2.1.336, dated December 3, 2026, included four improvements that reduced waiting, memory use and menu clutter.

**Memory.** The release improved memory use in several situations: terminal sessions that were resumed, sessions with many MCP (Model Context Protocol) servers, sessions with Remote Control on, longer `claude -p` runs and Agent SDK sessions, conversations that had been compacted, and the `/usage` command.

**File search.** Glob is the tool that finds files by a path pattern. In large repositories it became faster for patterns that name a folder. A pattern such as `src/**/*.ts` names `src`, so from this version the search covered only that folder.

**Web requests.** WebFetch is the tool that retrieves content from a site. Before 2.1.336, it waited a minute or more on a site that sent nothing. The release shortened that wait, so WebFetch gave up after 30 seconds with no data. The environment variable `CLAUDE_CODE_WEBFETCH_SILENCE_MS` changes the limit, and the value 0 turns the limit off.

**Plugin configuration.** The `/plugin` command stopped offering Configure options for a plugin option whose one choice is already the default. Plugins that have command hooks were the exception to this change.

To learn which version is installed, and therefore whether these changes are present, run:

```bash
claude --version
```